A support lead at a bicycle retailer keeps a shared document of carefully worded instructions for the team's AI model: one for drafting refund replies, one for summarizing complaints. Agents copy the text, paste it in and edit the customer details by hand, and old versions keep circulating.

The prompts feature of the Model Context Protocol (MCP) fits this need. MCP gives servers a standardized way to expose prompt templates to clients, and a prompt supplies structured messages and instructions for interacting with a language model. A developer on her team can publish each set of instructions as a prompt on an MCP server. A client can then do three things: discover which prompts are available, retrieve a prompt's contents, and provide arguments that customize it. In specification version 2026-07-28, discovery uses the `prompts/list` request, and retrieval with arguments uses `prompts/get`.